A nonprofit's program director is starting a volunteer project. She asks the organization's admin to script a new wiki area for it and to tell her afterward who has been granted access.

The admin creates a Confluence space with `POST /api/v2/spaces`. The confluence-api skill's endpoint reference in Anthropic's claude-tag-plugins repository gives this body shape:

```
{"name","key","alias","description":{"representation":"plain"|"view","value"},"roleAssignments":[...]}
```

`GET /api/v2/space-roles` lists the available space roles. Once the space exists, several endpoints sit under `/api/v2/spaces/{id}/`. `permissions` returns the space permission grants, which answers the director's question, and `operations` returns permitted operations. `labels` gives the space labels, whereas `content/labels` gives labels used on content in the space. `properties` holds arbitrary JSON and accepts both GET and POST.